**Shipping your two new files without the rest of the tree**

You wrote one agent definition and one environment definition for Claude Managed Agents inside a larger project, and only those should go live. Pointing the sync at the project folder would also collect every nested file that looks like a resource, whether or not you have read it. The safer form lists your files one by one on the Anthropic CLI's `ant apply` command line (2.18.0 or later). A directory or `.` suits only the case where everything beneath it should be applied.

```sh
ant apply --dry-run -v agents/summarizer.md environments/cloud.yaml
```